**Our Claude Managed Agents webhook endpoint was disabled the very first time an event was sent to it. I thought that took a long stretch of failures?**

Sustained failure is one trigger, but two others act immediately. Check the endpoint's `disabled_reason`:

- `auto-disabled: endpoint URL returned a redirect (3xx)` means your server answered with a `3xx`. Anthropic never follows redirects and disables the endpoint on the first attempt.
- `auto-disabled: endpoint URL resolved to an invalid address` means the URL resolved to a non-public IP at connect time.

Register a URL that answers directly without redirecting, uses HTTPS on port 443, and has a publicly resolvable hostname. After fixing the cause, re-enable the endpoint from the Console. Events emitted while it was disabled are not replayed.